**Confirming which organizations Claude Desktop loaded from policy**

After deploying `forceLoginOrgUUID`, the key that requires Claude Desktop logins to belong to a named organization, a Team or Enterprise plan administrator may want to verify that the app actually read the intended UUID or JSON array of UUIDs. The check happens inside the app once it has been relaunched: open the Help menu, go to Troubleshooting, and choose Generate Diagnostic Report.